Working from a browser, Lucía, who manages a small online bookshop, runs Claude Code in cloud sessions with an MCP (Model Context Protocol) server connected. Sometimes the server needs her to supply details or visit a page, and in earlier versions she never saw those requests.

Two releases addressed this. Claude Code 2.1.316 added a form card to cloud sessions, so she can fill in or decline a form that an MCP server asks for. Before that, the request was canceled without the user seeing it.

Claude Code 2.1.317 added a link card. When an MCP server asks her to visit a link, she can open it or decline it from the card, where the request previously went unseen. Each card offers the choice to decline.